**Q: The Claude Approvals check on my PR is titled "This change breaks a policy file". Which file do I fix, and where?**

Claude Approvals is the GitHub check that reports who still has to approve a pull request. That title means it refused the pull request's own copy of a policy file. Open the check's summary and read the messages under **Policy files in this change**, then fix the file in this same pull request.

A different case applies when the check's summary names your organization's policy file. That file is fixed in the config repository.